The analyzer agent in the skill-creator plugin has a benchmark mode, used when a skill has been tested over multiple runs. In that mode its role is to review all benchmark run results and generate freeform notes that help the user understand how the skill performed. The notes concentrate on patterns that would not be visible from aggregate metrics alone, meaning the summary figures already calculated across runs.